**Getting width and height from a box that Claude returned**

Claude marks a chart legend as `[40, 120, 300, 260]`. The last two numbers are not a size; they are the position of the lower-right corner. The legend begins 40 px from the left edge and 120 px down from the top, and it ends at 300 px across and 260 px down, making it 260 px wide and 140 px tall. Since the origin `(0, 0)` is the image's top-left corner, y grows downward. This two-corner layout is the `[x1, y1, x2, y2]` bounding box format.